**Guiding complex decisions without giving up simple arguments**

Guiding a user through a complex decision and accepting a straightforward input are both possible in a Claude Code slash command. Simple arguments, such as a project name read through `$1`, stay clear for the straightforward inputs. For the harder decisions, the command acts as an interactive wizard that leads the user through questions. According to the closing statement of `interactive-commands.md`, a reference of the command-development skill in the plugin-dev plugin of anthropics/claude-plugins-official, the tool that gives commands this wizard behavior is AskUserQuestion.